**Choosing the starting permission mode in Claude Code**

*New to Claude Code. Is there a way to pick how much it asks me before doing things, so every session starts that way?*

Yes. The setting is `permissions.defaultMode`, and it decides which permission mode new sessions begin in. Put it in a settings.json file:

```json
{
  "permissions": {
    "defaultMode": "acceptEdits"
  }
}
```

It takes a string, and the accepted values are `"default"`, `"acceptEdits"`, `"plan"`, `"auto"`, `"dontAsk"`, `"bypassPermissions"`, and `"manual"`, which is an alias for `"default"`. Out of the box the key has no value, and Claude Code then uses the built-in default for the surface you're running on. Note that `auto` and `bypassPermissions` are ignored in project and local settings, so those two belong in `~/.claude/settings.json`.